The hold that Claude Code's sec-default mod places on a skill's body at `session.append` is narrow. It stops the row from being reworded in transit, as a call of the Skill tool hands it over, and it does no more than that. A `tool.call` hook in a plugin that a person installed can still answer for a Skill call or swap `input.skill`, as it can for any tool. `allowManagedModsOnly` closes that gap.